**Showing Claude's tool arguments live in PHP**

*Q: I want to display tool arguments as they stream. I tried `$event->delta->partialJson`. Wrong name?*

Yes, the casing is off. In the Claude PHP SDK the property is `partialJSON`, with all four letters of `JSON` in capitals:

```php
$event->delta->partialJSON
```

Read it when the event's delta (the incremental piece it carries) is an `InputJSONDelta`. That property lets you show tool input as it arrives in a `createStream` loop.

For the finished arguments, don't join the fragments yourself. `Anthropic\Lib\Streaming\MessageAccumulator` builds the complete message with the tool input parsed. Validate that input before running the tool, since input that isn't valid JSON comes back empty.